The Early Reachability Audit is stage 2 of the attack-surface-analysis skill in Anthropic's Claude Security plugin for Claude Code. Its inventory admits a code path on two conditions. The path must be sensitive, complex, or both, and it must be early, meaning reachable before at least one of three boundaries: authentication, interaction by the victim, or the protocol state transition that should gate it. Sensitivity and complexity both have to be recorded "as evidence, not impressions".